A market research product uses a coordinator agent and several worker agents, one per competitor. The developer enabled a second model for guidance, then wrote in each worker's prompt, "ask for advice when stuck." She also told the coordinator to find that model among its agents and message it. Neither instruction has any effect.

In Claude Managed Agents (beta), the advisor is a model for mid-turn strategic guidance, and the session's primary thread alone consults it. It isn't part of the roster, the set of agents a coordinator delegates to. The coordinator's `list_agents` tool doesn't show it, `send_to_agent` can't reach it, and roster agents have no way to consult it.

She should remove both instructions. A stuck worker can send its question to the coordinator, which runs on the primary thread and is the one agent able to consult the advisor.